**With athletedata, do I get generic training advice from Claude, or does it actually use my data?**

Your data. The listing for the athletedata plugin in the Claude marketplace says you ask about your training in plain language and Claude answers from your own numbers, drawn from the apps you have connected. Among the things it covers are training load, fitness, fatigue and form, along with how each of them is trending. A question such as "Is my fatigue climbing faster than my fitness?" is the kind of plain-language request the listing describes, answered from your figures.